**Your sign-in choice decides Terraform's Claude workspace**

The workspace chosen at sign-in carries over to the Anthropic Terraform provider, and skipping that choice puts the provider in the organization's default workspace. That is how a login credential normally works. Signing in with `org:admin` as the sole OAuth scope gives a different result: the provider acts in no workspace, and the login has no workspace tie at all. Remove `workspace_id` from the provider block in that situation, since organization-level credentials (an `org:admin`-only login or an Admin API key, for example) can't be combined with it.